**The route hostname in `authorization_servers`**

`authorization_servers`, found in an MCP server's `/.well-known/oauth-protected-resource` document, decides whether you can go straight to the standard connector steps in one Claude Enterprise MCP tunnel case. That case is an OAuth authorization server that is internal or blocks Anthropic by source IP, has a tunnel route, and uses split metadata. When the entry lists the route's hostname, continue. When it doesn't, edit the document, because sign-in can fail otherwise.